**Is GitHub really required for Claude Code cloud sessions, or is it just the default?**

Cloud sessions depend on it. A cloud session runs your task in a cloud VM that starts from a fresh clone of your repository, and two operations need GitHub: cloning the repository in Anthropic-hosted environments, and creating pull requests.

There is a fallback when you start a cloud session from the terminal. If your repository has no git remote, or the Claude GitHub App isn't installed on it, Claude Code uploads your local repository instead of cloning. Creating a pull request still requires GitHub.